**Where server-side fallback runs, and how to switch it on**

Server-side fallback is a feature of Claude's Messages API that retries a refused request on another model inside the same API call. A refusal here means that a safety classifier declined the request. The caller makes one round trip and the response names the model that answered.

The feature is in beta. Two platforms offer it: the Claude API, and Claude Models on Google Cloud (Anthropic managed). On both it belongs to the Messages API, and Managed Agents doesn't have it.

Ten models can be the requested model:

- Claude Fable 5.2, Claude Fable 5.1 and Claude Fable 5
- Claude Mythos 5.2 and Claude Mythos 5.1
- Claude Opus 5.6, Claude Opus 5.5 and Claude Opus 5
- Claude Sonnet 5.6 and Claude Sonnet 5.5

Each request needs a beta header, and either of two values satisfies the requirement: `server-side-fallback-2026-07-01` or `server-side-fallback-2026-06-01`. The Python SDK takes the value through `betas`:

```python
client = anthropic.Anthropic()

response = client.beta.messages.create(
    model="claude-opus-5-6",
    max_tokens=1024,
    fallbacks="default",
    messages=[
        {
            "role": "user",
            "content": "How do I prevent buffer overflows in C?",
        }
    ],
    betas=["server-side-fallback-2026-07-01"],
)
print(response.model)
```

Setting `fallbacks` to `"default"` retries on the model that Anthropic recommends for the refusal's category.

A supported model and platform aren't the whole check, because three features can't share a request with `fallbacks`. They are batch processing, a fallback credit token and the client-side fallback middleware. A project that already has the SDK retry refusals through that middleware has to pick one approach for any given request.